**I assumed the Connectors API returns only opaque user IDs, so I'd need a second lookup to get names. Right?**

That extra lookup isn't necessary. Wherever a Connectors API entry names a member of your organization, it carries that person's user ID, name and email address together. Responses therefore contain personal data about members, which is worth knowing before you print them to logs or copy them into another system.

The Connectors API is part of the Admin API and is in beta for Claude Enterprise organizations, excluding those with HIPAA readiness enabled. While the Compliance API is on, a Compliance Access Key with `read:compliance_org_data` can call its read endpoints, provided each request includes `anthropic-beta: ce-connectors-2026-09-16`.